**Q: In Anthropic's mcp-builder example server, the search fields are all optional and `limit` has no ceiling, correct?**

No on both counts. In the complete example of the mcp-builder Python guide (anthropics/skills repository), the Pydantic input model `UserSearchInput` requires `query`, which must be 2 to 200 characters, and restricts `limit` to the range 1 to 100 with a default of 20. `offset` defaults to 0 and cannot be negative, and `response_format` defaults to Markdown. The model config strips whitespace from strings and validates on assignment.

```python
class UserSearchInput(BaseModel):
    model_config = ConfigDict(
        str_strip_whitespace=True,
        validate_assignment=True
    )

    query: str = Field(..., description="Search string to match against names/emails", min_length=2, max_length=200)
    limit: Optional[int] = Field(default=20, description="Maximum results to return", ge=1, le=100)
    offset: Optional[int] = Field(default=0, description="Number of results to skip for pagination", ge=0)
    response_format: ResponseFormat = Field(default=ResponseFormat.MARKDOWN, description="Output format")
```